The inventory-planner skill in Anthropic's Small Business plugin covers what Claude does when a vendor comes back with a substitution or a partial shipment. Claude recomputes days of cover, meaning how long stock will last, on what is actually coming rather than on what was ordered. It then reports the gap to the owner and says whether that gap changes the stockout date, the day the item is expected to run out.